Memories and Memory Versions sit side by side under a memory store in the Managed Agents (beta) SDKs, yet they are removed differently. A memory can be deleted, though not archived. A memory version allows neither action. Apart from `list` and `retrieve`, the one method it offers is `redact`, which Python code reaches as `client.beta.memory_stores.memory_versions.redact`.